# Budgeting and pacing bulk Claude work in a Workspace

Treat the Workspace spend limit in the Claude Console as a figure that batched work might pass by a small amount, since many requests run concurrently at high throughput. For pacing, keep two counts in mind, because both are rate limited: the HTTP calls sent to the Batches API, and the batched requests still waiting their turn. These two behaviors shape how a Workspace uses the Message Batches API.